To use Claude Managed Agents on Amazon Bedrock from TypeScript, a project needs a release of Anthropic's Bedrock SDK that includes that support. It shipped on 2026-12-01, in version 1.2.0 of `@anthropic-ai/bedrock-sdk`. A project still on 1.1.0 or an earlier release predates the feature and has to upgrade to get it.